A local failure on region, profile or credential lookup in the Bedrock/AWS unit tests of Anthropic's Ruby SDK can come from the developer's own machine, since these tests pick up `~/.aws` profiles and `AWS_*` environment variables. The remedy given in the CLAUDE.md of anthropic-sdk-ruby is to unset `AWS_*` and rerun with `AWS_CONFIG_FILE=/dev/null AWS_SHARED_CREDENTIALS_FILE=/dev/null`. Live tests that contact real cloud providers are a separate group, and they run only when `ANTHROPIC_LIVE=1` is set.